The Small Business plugin is installed from within Claude, on the web or in the desktop app, on a Pro, Max, Ultra, Team or Enterprise plan. The steps are:

1. Open Claude and select Customize in the left sidebar, then Plugins.
2. Open Discover.
3. Select Small Business, then Add.
4. Connect your tools when asked.

Once the plugin is added, all of its skills (instruction sets for specific tasks) are available.